**`/status` and the Amazon Bedrock Mantle endpoint**

`/status` is the Claude Code command to run after you set the environment variable `CLAUDE_CODE_USE_MANTLE`. Mantle is an Amazon Bedrock endpoint with its own model lineup. With the variable in effect, the command's output should include this label:

```text
Amazon Bedrock (Mantle)
```

If the label doesn't appear, the variable is not reaching the Claude Code process. Check the shell where you launched `claude`, or put the variable in the `env` block of your settings file.